**Three helpers at a mobile app studio, three different answers**

A mobile studio wants its Claude-based helpers to stop idling, and it reviews them one by one.

The first runs on Claude Managed Agents and starts builds that last minutes, time it could spend writing store descriptions. This is the case for async tools in Claude Managed Agents (beta, select models), which let an agent work and respond while tool calls run. The studio sets `async_tools` to `{"type": "enabled"}` at session creation, with the `managed-agents-2026-04-01` beta header.

The second, also on Managed Agents, only looks up ticket statuses. All of its tool calls are short, so a session without async tools is simpler.

The third is a program in which the studio runs its own tool loop. For that one, the matching feature is async tools on the Messages API rather than the Managed Agents version.